A Claude Code session with no project set still shows up in Claude's spend reporting, grouped with other spend outside projects under "Not in a project." If the work did happen in a project but that project lacks a value for the tag, the label is "No tag value." A missing project simply had no usage in the dates picked. All of this applies to Spend by project in the project tags beta (Enterprise plans), whose data is incomplete for dates before the organization got the feature.